A file's content and a file's metadata are retrieved separately in the Anthropic Go SDK (anthropic-sdk-go). The content lives at GET /v1/files/{file_id}/content and arrives as a raw `*http.Response` instead of an SDK type, and the method for it is `client.Files.Download`. The metadata lives at GET /v1/files/{file_id} and arrives as an `*anthropic.FileMetadata`, and the method for it is `client.Files.GetMetadata`.

```go
// downloadQuery is an anthropic.FileDownloadParams
resp, err := client.Files.Download(ctx, fileID, downloadQuery)

// metadataQuery is an anthropic.FileGetMetadataParams
metadata, err := client.Files.GetMetadata(ctx, fileID, metadataQuery)
```